**Streaming works together with server-side fallback**

Server-side fallback on the Claude API, where the switch to another model happens on the server, is compatible with streaming. Streaming means that the response text reaches the application as it arrives, so the application can display it right away. When the two are combined, the application shows that incoming text and can also mark the point in the response where another model takes over. Claude Platform illustrates the combination in "Streaming a response with server-side fallback."